**Waiting for a plugin's security scan in the Claude directory**

A submitted plugin bundle goes through a security scan, which may be queued or already in progress when the developer looks. No action is needed from the developer in either case. Even an attempt that breaks down because of a failure at GitHub or at Anthropic is handled for them, since the directory tries again. Throughout this stage the developer portal at claude.ai/directory/manage labels the plugin **Scanning**.